**My checkout clearly has commits, so why does `claude ultrareview` complain that it has no branches?**

Having commits doesn't mean having branches. This sequence, for example, leaves you on a detached HEAD with no refs:

```bash
git init
git fetch <url>
git checkout FETCH_HEAD
```

To upload your repository for an ultrareview, Claude Code packages it as a git bundle, and it can't bundle a repository that has no branches or other refs. Both `/code-review ultra` and `claude ultrareview` therefore refuse before the cloud session starts, with a message that begins:

```text
Your checkout has no branches (detached HEAD only), which cloud review can't bundle.
```

Versions before v2.1.221 attempted the review, and the upload failed.